**Safeguards for the main conversation while viewing another agent**

While you view the transcript of a Claude Code subagent or fork (a subagent that inherits the whole conversation), two safeguards cover built-in commands aimed at the main conversation. A confirmation request comes first for the three commands that act on the main conversation: `/compact`, `/clear`, and `/rewind`. The commands that choose the main conversation's model and fast mode are unavailable from that view, and those are `/model` and `/fast`.